**Questions and answers: streaming and tools together in `@anthropic-ai/sdk`**

*Which call streams a Claude API conversation that uses tools?*
In the TypeScript SDK it is the tool runner, `client.beta.messages.toolRunner(...)`, in the SDK's beta namespace, created with `stream: true`.

*Why does the code need two loops?*
The runner works in iterations, one message each. Iterating the runner yields a stream per message, and iterating that stream yields its events.

```typescript
const runner = client.beta.messages.toolRunner({
  model: "claude-opus-5-6",
  max_tokens: 64000,
  tools: [getWeather], // a tool built with betaZodTool
  messages: [{ role: "user", content: "Is it warmer in Paris or London?" }],
  stream: true,
});

for await (const messageStream of runner) {
  for await (const event of messageStream) {
    if (
      event.type === "content_block_delta" &&
      event.delta.type === "text_delta"
    ) {
      process.stdout.write(event.delta.text);
    }
  }
}
```

*How is the answer printed?*
The check used for plain streaming applies unchanged in the inner loop: match a `content_block_delta` whose delta is a `"text_delta"`, then write `event.delta.text`.

*Is `stream: true` enough to see tool arguments form gradually?*
No. Unless the tool has `eager_input_streaming: true`, the API buffers every tool-input parameter, and `input_json_delta`, which carries the tool input, shows up in a single burst at the end.

*Where does that flag go?*
The installed SDK version decides. From 0.136.0 onward it is an option inside `betaZodTool({...})`, beside `name` and `inputSchema`. Earlier releases need it added to the object that the helper returns: `{ ...betaZodTool({...}), eager_input_streaming: true }`.